**Q: In code review, a teammate called the `stop_reason` check on our Claude Messages API calls "just more error handling." Is he right?**

No, the two cover different situations. An error means the API failed to process your request. The `stop_reason` field belongs to the opposite case: every successful Messages API response carries it, and it explains why Claude stopped generating. A request can therefore succeed and still leave work for your application.

Treat the field as a branch point with four possible actions: use the output as it is, continue the conversation, retry, or fall back to another model. For instance, `end_turn` marks a naturally completed response that you can normally use, while `refusal` calls for a retry on a fallback model.